`context_window`, `inference_geo` and `model` can each be null in rows of `GET /v1/organizations/analytics/usage_report` even when the request groups by them. This is the legacy Claude API usage report for Claude Enterprise organizations, read with a `read:analytics` key. `context_window` (`0-200k` or `200k-1M`) is null when there is no context-window tier, as with code execution. `inference_geo` (`global` or `us`) is null when the region is unset; those are the rows that `inference_geos[]=not_available` matches. `model` is null when usage or cost is not attributed to a specific model, such as code execution or some flat fees.